A Claude Console organization with Enterprise Frontier Safeguards (EFS) has no way to switch off Anthropic's Compliance API by itself, because two features, Safety Cases and Access Transparency, need that API. The rule also holds inside a Claude Enterprise tenant, where a parent organization sits above its workload organizations, called linked organizations. If the parent disables the Compliance API, a linked Claude Console organization with EFS still has it on.